Tags at a consumer electronics maker form a tree: "Prerelease" sits above "Prerelease / Audio" and "Prerelease / Wearables." A developer put only the top tag's ID in the deny list for Claude uploads, and a wearables deck went straight through.

The cause is how Microsoft Purview sensitivity labels are stored. A file names only the label that was applied to it, so the deck carries the sublabel's GUID and not its parent's. In Inference hooks file checks (beta, Claude Enterprise), the AI security server matches each `label_id` in a `found` answer against its blocked GUIDs, and the parent's GUID never appears for that file.

The deny list needs the GUID of every sublabel alongside the parent. Microsoft's guide [Create and configure sensitivity labels and their policies](https://learn.microsoft.com/purview/create-sensitivity-labels) shows how to list them.